**Q: We usually wave through config-only pull requests. One just came in that touches only `.mcp.json`. It's merely a list of MCP servers for Claude Code, so can I skip a close read?**

Review it as carefully as you would review code. `.mcp.json` holds the commands that start your project's MCP servers, and Claude Code runs those commands on your computer. A server's entry includes fields like these:

```json
"command": "uvx",
"args": ["--from", "mcp[cli]==2.4.0", "mcp", "run", "path/to/server.py"]
```

Changing those fields changes what runs on each teammate's machine when they start a session in the repository. Claude Code normally asks for approval before starting a repository's MCP server in an interactive session, but running `claude -p` with a single prompt skips that approval and starts project MCP servers right away.